Impel, a company that builds vertical AI solutions for automotive dealers and OEMs, uses Claude-based triage agents in its support organization. According to Anthropic's customer story on Impel, these agents read open support cases against the account's history and draft resolution notes. The story reports that Impel's support reps handle 20% more cases with the agents in place.